# Worked Example: Decoding a Zoom RTMS Event Number

Suppose a log from a Zoom RTMS client shows event values 3, 8, 12 and 21. The meaning depends on the enum, because RTMS has two event lists. Both appear in the data-types file of the RTMS skill in the partner-built Zoom plugin for Claude (Anthropic's knowledge-work-plugins repository), which calls itself a complete reference for all RTMS enums and constants and also lists RTMS_MESSAGE_TYPE and RTMS_STATUS_CODE.

**RTMS_EVENT_TYPE** has 0 UNDEFINED (default), 1 FIRST_PACKET_TIMESTAMP, 2 ACTIVE_SPEAKER_CHANGE, 3 PARTICIPANT_JOIN, 4 PARTICIPANT_LEAVE, 5 SHARING_START, 6 SHARING_STOP, 7 MEDIA_CONNECTION_INTERRUPTED, 8 PARTICIPANT_VIDEO_ON and 9 PARTICIPANT_VIDEO_OFF.

**RTMS_ZCC_VOICE_EVENT_TYPE**, for Zoom Contact Center voice, has 0 UNDEFINED and then values 8 to 28.

**Value 3** exists only in the first list, so a participant joined.

**Value 8** is ambiguous. It is PARTICIPANT_VIDEO_ON (camera turned on) in one enum and CONSUMER_ANSWERED in the other. Value 9 overlaps too: PARTICIPANT_VIDEO_OFF (camera turned off) or CONSUMER_END.

**Value 12** can only be a Contact Center event: USER_HOLD. Its neighbors are 10 USER_ANSWERED and 11 USER_END (user or agent), 13 USER_UNHOLD, 14 MONITOR_STARTED, 15 MONITOR_TRANSITIONED, 16 MONITOR_ENDED and 17 TAKEOVER_STARTED.

**Value 21** is TRANSFER_COMPLETED. The other transfer events are 18 TRANSFER_INITIATED, 19 TRANSFER_CANCELED, 20 TRANSFER_ACCEPTED, 22 TRANSFER_REJECTED and 23 TRANSFER_TIMEOUT. The enum ends with conference events: 24 CONFERENCE_CANCELED, 25 CONFERENCE_PARTICIPANT_CANCELED, 26 CONFERENCE_PARTICIPANT_INVITED, 27 CONFERENCE_PARTICIPANT_REJECTED and 28 CONFERENCE_PARTICIPANT_TIMEOUT.